On a marina's operations dashboard sits a big red button labeled "Stop agent." Behind it, the developer wired a call that strips Google Cloud permissions. In a drill, the button is pressed and the berth-assignment agent carries on reassigning boats.

The button targets the wrong control. With Claude Managed Agents (beta) on Claude Models on Google Cloud (Anthropic managed), revoking Google Cloud access leaves a running session running and does not stop a scheduled deployment.

Rewire the button to the Managed Agents stop controls. Have it send the session a `user.interrupt` event by itself, which stops the model response immediately, though a tool call in progress can complete first. If a schedule launches the agent, the button must also pause the deployment, or archive it when the schedule should end permanently. Neither deployment action stops sessions already running, which is why the interrupt is still needed.